**Finding out why a member has a connector**

Tomás, an IT administrator at a furniture manufacturer on a Claude Enterprise plan, notices that a designer can use the Slack connector. The designer sits in three groups, and Tomás has been opening roles one by one to guess which is responsible.

"View effective role" answers this directly. In Organization settings > Members, Tomás opens the "⋮" menu on the designer's row, selects "View effective role," and opens the Connectors tab. It lists each connector's effective permission level and names the role that grants it. The option appears only when the member's role is "Custom" and at least one custom role reaches them through a group.

Nothing can be changed from this view, because it is read-only. To alter what the designer can do, Tomás edits the roles assigned to the designer's groups in Organization settings > Roles.